**"Possible 400 error" models and the two-step test**

"Possible 400 error" describes Claude Fable 5.1, Claude Opus 5.5, Claude Sonnet 5.5, and Claude Haiku 5.5: a failed prefix check on them ends in either a 400 error or no error. A two-step test shows which one a request gets.

1. In a conversation holding a thinking block from one of those models, change or add `system`, which invalidates the block.
2. Send it to the same model with the beta header `thinking-binding-controls-2026-08-01` and `prefix_mismatch_behavior` unset.

What comes back describes that single request only.